**Q: New admin here. Our scientists had lists of permitted websites in the old Claude Science desktop app. How do I find out which sites they relied on so I can allow them in Claude?**

Ask the scientists for them. Members who are moving from the standalone Claude Science app to Claude Science (beta) in Claude can send you their list of allowed websites, and you can then add those sites for your organization. This is worth doing during the transition, because most organization settings from the standalone app don't carry over automatically, and network access is one of the areas to review when you set up Claude Science. Keep in mind that the network access option in **Set up**, under **Organization settings > Claude Science**, applies to your whole organization and usually starts on.